**Prompt evaluation**

Prompt evaluation is the practice of measuring a prompt's effectiveness through automated testing. In development with the Claude API it takes a different approach from prompt engineering, the set of techniques for writing better prompts. Prompt engineering concerns how a prompt is written. Prompt evaluation sets that question aside and asks how well the prompt works once it has been drafted, relying on automated tests to find out.